Before loading her company's Claude groups into a warehouse table, a data engineer has to define its columns. She would rather get the schema right once than add columns later.

The Claude API's List Compliance Groups endpoint (`GET /v1/compliance/groups`) returns group objects in its `data` array, and each one has seven fields:

- `id`: string, the group identifier.
- `created_at`: creation timestamp in RFC 3339 date-time format, or null.
- `description`: string.
- `name`: string.
- `roles`: array of role ID strings assigned to the group, or null.
- `source_type`: string, `direct` or `scim`, for how the group was created.
- `updated_at`: last-updated timestamp in RFC 3339 format, or null.

She creates one column per field. The columns for `created_at`, `roles` and `updated_at` need to accept null.